**Worked example: a responsive argument drafted with the brief-section-drafter skill**

Suppose a lawyer who has already submitted an opening brief asks Claude for a responsive argument, using the brief-section-drafter skill from the litigation-legal plugin in Anthropic's claude-for-legal repository.

Claude starts by identifying the type of brief section. The skill recognizes four: a statement of facts, which needs the chronology, key documents and deposition cites; a standard of review, which needs the procedural posture; an argument; and a conclusion, which asks for the relief the client wants. An argument makes the legal case, so the inputs here are the issue, the authorities and the facts.

Because an opening exists, the skill's distinction between echoing and repeating applies. The new draft should keep the opening's key terms, its framing of the central issue and its characterization of the opponent's theory. It should not lift whole sentences or rerun an argument verbatim, since the skill warns that "A rebuttal that sounds like a re-read of the opening loses ground."

Assume next that one of the lawyer's points runs against the authority. The skill has Claude say so and lay out three options: press the point with a suggested framing, concede it and pivot to a stronger point, or drop it. The flag carries the marker `[review — strategic call]`. The same treatment applies when the facts do not support a point or an inference is a stretch.

Finally, imagine a sentence asserting two things with one case cited for both. At cite-check, the skill's method is to read the brief's proposition, read what the case actually holds and compare them element by element. If the holding backs only one assertion, the cite offers partial support, the error the skill considers hardest to catch.